When you add an OpenTelemetry destination in the Claude Console, you may not be asked for an **OTLP endpoint URL**, **Request headers**, or a **Traces endpoint URL** at all. That happens when your observability platform is one the Console lists, in which case it requests platform-specific details like an API key instead. For a platform missing from the list, the option to select is **Custom**. This choice is made in the destination's **Provider** field.